City transit planners share a gateway that accepts a credential in one particular header only, and it is not the one that their command-line calls to the Claude API use. A developer on the timetable project has to move the key across.

The `ant` CLI sends the API key in the `Authorization` header. For a proxy or gateway that requires `X-Api-Key`, put that line in `ANTHROPIC_CUSTOM_HEADERS`, the variable for extra headers. Unset `ANTHROPIC_API_KEY` and `ANTHROPIC_AUTH_TOKEN` as well, so that `Authorization` isn't also sent:

```bash
unset ANTHROPIC_API_KEY ANTHROPIC_AUTH_TOKEN
ANTHROPIC_CUSTOM_HEADERS="X-Api-Key: <key>" ant models list
```

Named profiles are an exception. With `--profile`, the `X-Api-Key` line is ignored unless a key or token is piped to the command. The variable also requires the latest version of `ant`, and the CLI ignores it on Claude Models on Google Cloud (Anthropic managed).